**Does the web search `max_uses` counter reset on every API request?**

*I've been assuming each Messages API call gets a fresh allowance of searches. My agent loop sends tool results back several times.*

The limit is per turn, and one turn can cover several requests. A request continues the current turn in two cases: it resumes after a `pause_turn`, or its last message holds nothing but `tool_result` blocks. Searches that Claude made in earlier requests of that turn count against `max_uses`. The exception is earlier searches that Claude ran from code execution through dynamic filtering (code that filters results, available on `web_search_20260209` and later), which are not counted this way. Resuming with a resumption token, part of the Resumable Messages beta, follows a different rule: there the limit applies per request.